**Will old public links break when moving to a Team plan?**

People who already hold a public link to something you made in a Claude chat can go on opening it once you upgrade to Team. The condition is timing: the link has to come from before the upgrade, while you were on a Free, Pro, Max, or Ultra plan. Links of this kind belong to published chat artifacts, the legacy artifacts shared with the "Publish" button.